Traditional, non-agentic projects put review at the end. An agent-driven code modernization flips that order and spends subject matter expert time near the start, so that expert feedback can adjust the agentic workflow and the certificate, meaning the conditions each change must satisfy, ahead of the full run. When experts approve sample changes, that approval helps justify lighter review for work where confidence is high. Anthropic sets out this pattern in its September 23, 2026 article "How to prepare for AI-driven code modernization projects."